The single sign-on token of an administrator, or of the person who created the agent, is the credential for pausing an agent on a self-hosted Claude Managed Agents server. The server API key can stand in for the token when the server has no single sign-on or when you can't get a token. That substitute isn't guaranteed to work, because the server's single sign-on settings can refuse the key.